**Model ID `claude-opus-5-6`**

`claude-opus-5-6` selects Claude Opus 5.6, which is built for long-running agentic coding and for knowledge work. Requests carried over from Claude Opus 5.5 can keep their thinking, effort, and tool choice settings, since the newer model accepts the same ones. Anyone who reaches Claude through a cloud platform should look up that platform's model ID and setup before doing anything else.